**Memo to a new administrator: what to expect from Purview label reporting in Claude Enterprise**

You asked what Claude does with the sensitivity labels (MIP labels) that Microsoft Purview Information Protection puts on files. Here is a summary for planning.

*Reporting.* The Compliance API shows the labels of Word, Excel, PowerPoint, and PDF files that members upload to a chat or project. Anthropic takes the labels from the file itself, so there is no work to schedule in Purview and nothing to turn on in Claude. The feature is in beta.

*Availability.* Confirm that your organization receives labels before you build on them. Some don't, such as organizations on a HIPAA-ready Enterprise plan or with zero data retention.

*Gaps.* The result sits in a `purview_sensitivity_labels` field, whose `type` says whether the labels were read. Expect some uploads to come back without a reading:

| Example upload | `type` to expect |
| --- | --- |
| A file larger than 30 MiB | `not_checked` |
| A file whose label read didn't finish | `not_checked` |
| A password-protected, damaged, or older-format Office file | can be `unreadable` |
| An image | `not_applicable` |

When `type` is `found`, the `labels` array lists what Anthropic found, and even that list can be empty or incomplete.

*Enforcement.* Reporting and control are separate features. The Compliance API returns the labels that a file had at upload. If you want an upload allowed or denied according to its label, use label checks in Inference hooks.

*Access.* File metadata and chat messages require a Compliance Access Key with the `read:compliance_user_data` scope.